**The response finished fine, but `thinking` is an empty string. Should I throw that block away?**

*My Claude API code assumes that a normal finish with `display: "summarized"` always includes summary text. Today one block had none.*

Keep the block, and drop that assumption. A thinking summary can be absent even when the response ends normally, so your code should always tolerate an empty `thinking` field.

What matters is the `signature`, the field that holds the full thinking in encrypted form. The API uses it to verify that Claude wrote the block and to restore the reasoning on later requests. If the block has a signature, it is valid and goes back as usual: add the response's `content` to `messages` unchanged, as one assistant message. When you return tool results, sending every thinking block of the turn in progress is required.